**Same environments, different everything else**

Two translators at a board-game publisher compare screens while trying a rulebook-localization agent. Their environment lists match exactly, yet one has four memory stores and the other has none. They file it as a bug.

This is how roles work on a self-hosted Claude Managed Agents server. In the server's console, the webpage for managing agents, anyone with the `developer` or `user` role sees every environment. For agents, sessions, vaults, memory stores, and skills, those people see only what they created under their own sign-in. The four memory stores were created by the first translator, so only she and the administrators see them, since administrators see everything on the server. Switching to code wouldn't widen the second translator's view, because a person's role determines the same things in the API.